First ask whether your SMTP server wants a sign-in from self-hosted Claude Managed Agents. If not, delete `username` and provide no password at all. If it does, the password goes in the server's environment: the `.env` file on Docker Compose, or a Secret on Kubernetes. That Secret is `cma-server-keys`, unless `server.secretName` is set or the values file has `earlierNames: true`, in which case you use that name or the earlier names. The variable in either deployment is `CMA_MAIL__PASSWORD`.